Two colleagues at a market research firm disagree about their search agent. One wants it to think as long as possible, and the other wants it as cheap as possible. Anthropic's article "Reducing cost and improving performance with Claude Platform" says effort, the setting for how hard Claude works, can be miscalibrated in either direction. Too high can cause over-thinking, which adds cost and latency and can degrade answer quality, because deliberation only helps while there is still evidence to find. On Humanity's Last Exam (without tools), Fable 5.1's last step to max effort cost 46% more for no measurable gain. Too low, and Claude stops before it has enough evidence. It makes fewer tool calls, may answer from the first search result instead of the third, and skips its own check. The answer looks finished but is built on partial information.